LLM routing criteria and common criteria are the two groups of success measures for support ticket routing with Claude. The first group holds standard benchmarks for routing done by a large language model (LLM): classification consistency, adaptation speed, multilingual handling, edge case handling, bias mitigation, prompt efficiency, and explainability score. The second group might be useful regardless of whether an LLM is involved, and it includes routing accuracy, time-to-assignment, rerouting rate, escalation rate, and cost per ticket, among others.